A junior analyst at a small fund reads an AI-generated company profile and wonders whether the revenue figure came from the data pull or from the assistant's recollection of a long chat.

The tear-sheet skill in the S&P Global partner-built plugin (GitHub repository anthropics/financial-services) addresses this with its Intermediate File Rule. A tear sheet is a one-to-two page company summary, here built as a Word document from S&P Capital IQ data. The rule requires that all data retrieved from the MCP tools be saved to structured intermediate files before the document is generated. Those files, "not conversation context", are the single source of truth for every number in the document. When the skill reaches Step 4, formatting the DOCX, it instructs Claude to read values from the files. The plugin's README still says to always verify LLM-generated outputs for correctness.